**Q: I think the dates on Anthropic's RBAC Groups in Terraform are formatted text rather than numbers. Do I have that right?**

You do. In the `anthropic_rbac_groups` data source of the Anthropic Terraform provider (`anthropics/anthropic`, in public beta), both time attributes have the String type and hold RFC 3339 timestamps, a standard text format for a date and time.

The two attributes record different moments. `created_at` gives the time when the RBAC (role-based access control) Group was created, and `updated_at` gives the time when the group was last updated. They appear on each entry of the `items` list and are read-only, so a configuration can read them but cannot set them through this data source.